**Event deltas, overrides and webhook events for Managed Agents in Java**

Streaming event deltas from Claude Managed Agents, applying agent overrides, paginating in reverse, scoping vault credential injection, and working with agent and deployment webhook events all gained Java support on 2026-06-30. One release of the Anthropic Java SDK accounted for the whole set: version 2.47.0.